Several experimental features can be listed in one Claude API request, separated by commas in the `anthropic-beta` header, so a `400` raises the question of what was refused. The error text quotes the offending value, whether the name was invalid or the organization lacked access to that beta. It also suggests consulting platform.claude.com/docs or trying again without the header. That text sits in the `message` field of the `error` object:

```json
"message": "Unexpected value(s) `invalid-beta-name` for the `anthropic-beta` header. Please consult our documentation at platform.claude.com/docs or try again without the header."
```